At a research institute on a Claude Enterprise plan, several groups have started generating single-cell RNA-seq data. Fatima, the Organization Owner, keeps getting emails asking how Claude could help filter out low-quality cells, and she would rather set something up at the organization level than answer each one.

The single-cell-rna-qc skill fits: it lets Claude run quality control on .h5ad and .h5 files with MAD-based filtering and visualizations. In Claude.ai, an Organization Owner on a Team or Enterprise plan adds it as follows:

1. Download the ZIP for the single-cell-rna-qc skill.
2. In Organization settings, search for "Skills", click the first result, and make sure the switches for skills and code execution are both on.
3. Open the organization's skills and plugins, select the add button at the top, and upload the skill zip file.